Teams running Claude Models on Google Cloud (Anthropic managed) have three ways to manage where OpenTelemetry spans are delivered: the SDK, the CLI, and plain HTTP. All three rely on Google Cloud credentials. CLI users skip the `ant auth login` sign-in and remove CLI credentials like `ANTHROPIC_API_KEY` and `--profile`. Anyone sending a cURL or other HTTP request for a telemetry destination targets the organization-level base URL, recognizable by its `/claudeOrganization/invoke` ending.